`com.anthropic:anthropic-java` is the Maven Central artifact for the Anthropic Java SDK, which Java programs use to call the Claude API. The quickstart pins version 3.27.0, and Maven Central lists the current version. A Gradle project declares the dependency in `build.gradle.kts`:

```kotlin
repositories {
    mavenCentral()
}

dependencies {
    implementation("com.anthropic:anthropic-java:3.27.0")
}
```

A Maven project declares it in `pom.xml`:

```xml
<dependency>
  <groupId>com.anthropic</groupId>
  <artifactId>anthropic-java</artifactId>
  <version>3.27.0</version>
</dependency>
```